**Is the built-in toolset in Claude Managed Agents all-or-nothing? I have two agents that need very different subsets of it.**

You can trim it per agent, from either direction. In Claude Managed Agents (beta), the `agent_toolset_20260401` entry has a `default_config` that sets the baseline and a `configs` list that overrides individual tools by name.

Allow-list style starts with everything off and enables a few tools. This Python value produces a read-only reviewer:

```python
tools=[{"type": "agent_toolset_20260401",
        "default_config": {"enabled": False, "permission_policy": {"type": "auto"}},
        "configs": [{"name": n, "enabled": True} for n in ("read", "glob", "grep")]}]
```

Deny-list style starts with everything on and removes a few. This one suits a test writer that edits and runs code without the web tools:

```python
tools=[{"type": "agent_toolset_20260401",
        "default_config": {"enabled": True, "permission_policy": {"type": "auto"}},
        "configs": [{"name": n, "enabled": False} for n in ("web_fetch", "web_search")]}]
```

Pass either value to `client.beta.agents.create` for the agent it belongs to.